Omar teaches statistics and opened an incognito chat in Claude to try out exam ideas. The back-and-forth goes fine until he asks Claude to run a simulation and hand him the results as a spreadsheet, at which point neither the calculation nor the file arrives.

His Max account has the new Claude experience that merges Claude Cowork and chat. Incognito chats still work in it, with a current limitation: Claude can't create files or run code in them. For the simulation and the spreadsheet, Omar needs a regular conversation, where Claude can run code and the files it creates appear alongside the conversation. The merged experience is available on Pro, Max, and Ultra plans, and on Team and Enterprise plans where Chat and Cowork unified is turned on.